**Moving a project to a newer Claude model with Claude Code**

Updating a codebase for a newer Claude model is work that Claude Code can take on. Consider a project that calls the deprecated Claude Opus 4.5 (`claude-opus-4-5@20251101`) on Claude Models on Google Cloud (Google managed). To have Claude Code migrate that code to the most recent Opus model, type the `/claude-api` command with this instruction:

```text
/claude-api migrate this project to the latest Claude Opus model
```